# How to create, inspect, and delete a spend cap on a Claude apps gateway

A Claude apps gateway with an `admin:` block in `gateway.yaml` serves an admin API for spend caps. The commands below authenticate with a key from `admin.write_keys`.

**1. Create the cap.** A `POST` creates or updates the cap for one `{scope, period}` pair. Write the amount as a whole-number string of USD cents, so $100 becomes `"10000"`. Any `currency` other than USD gets a `400`.

```bash
BASE=https://claude-gateway.internal.example.com/v1/organizations/spend_limits

curl -sS "$BASE" \
  -H "x-api-key: $GATEWAY_ADMIN_WRITE_KEY" \
  -H "Content-Type: application/json" \
  -d '{"scope": {"type": "rbac_group", "rbac_group_id": "contractors"}, "amount": "10000", "period": "daily"}'
```

**2. List caps.** Narrow the list with `scope_type`, which takes `organization`, `rbac_group`, or `user`. The other query parameters are `limit`, `after_id`, and `before_id`.

```bash
curl -sS "$BASE?scope_type=rbac_group" -H "x-api-key: $GATEWAY_ADMIN_WRITE_KEY"
```

**3. Fetch or delete one cap.** Cap IDs start with `spl_`. A delete answers with `{type: "spend_limit_deleted", id}`.

```bash
curl -sS "$BASE/$CAP_ID" -H "x-api-key: $GATEWAY_ADMIN_WRITE_KEY"
curl -sS -X DELETE "$BASE/$CAP_ID" -H "x-api-key: $GATEWAY_ADMIN_WRITE_KEY"
```

**4. Read failures.** The conventions match Anthropic's Admin API. Errors arrive as `{type: "error", error: {type, message}, request_id}`. Successful and failed admin responses both include a `request-id` header, and an error body repeats the value as `request_id`.

The create and the delete above are mutations, so each one records a before/after row in `admin_audit` within the same transaction as the change. The row names the caller as `admin-key:<id>` for an API key or `oidc:<sub>` for a gateway bearer token, where `sub` is the user ID from your identity provider.